**Where `allowAllClaudeAiMcps` is read**

`allowAllClaudeAiMcps` restores claude.ai connectors that `managed-mcp.json` suppresses, and Claude Code reads it only from admin-controlled policy tiers:

* server-managed settings
* an MDM-deployed plist or HKLM registry key
* a system `managed-settings.json` file

In user or project settings the key has no effect. Users therefore cannot re-enable connectors that the file's exclusive control over MCP servers removed.